A random `x-trace-id` header on each outgoing request takes one small class in the Anthropic PHP SDK. The class adds the header with `withHeader()`, hands the modified request to the `$next` closure, and returns the response that comes back. Its method types, `RequestInterface` and `ResponseInterface`, are imported from `Psr\Http\Message`. That method is `handle()`, and the interface being implemented is `Anthropic\Middleware`.

```php
use Anthropic\Middleware;
use Psr\Http\Message\RequestInterface;
use Psr\Http\Message\ResponseInterface;

final class TracingMiddleware implements Middleware
{
    public function handle(RequestInterface $request, \Closure $next): ResponseInterface
    {
        $traced = $request->withHeader('x-trace-id', bin2hex(random_bytes(8)));

        return $next($traced);
    }
}

$client = new Client(requestOptions: ['middleware' => [new TracingMiddleware()]]);
```